The QuickDesign skill tells Claude not to loop indefinitely when resolving a brand's Facebook page for `quickdesign spy add`, the command that registers a brand in the Spy Brands competitor ad library. If the resolution strategies fail, Claude is to accept that the brand can't be added in that turn, tell the user so, and suggest that they get the Facebook URL manually.